To learn whether a Claude Enterprise organization has a Connector for a directory listing, look on the Connector Request for an ID starting with `mcpsrv_`. It is present no matter how the Connector was added, and null means there is none, also after a removal. That field of the beta Connectors API is `connector_id`. Whether members are barred from asking by a Connector Request Block is shown in the boolean `blocked`.